**Reading a refusal's fields safely in Ruby beta code**

Ruby code that reads the fields of a Claude refusal through the beta types needs a type check from Anthropic Ruby SDK 2.25.0 onward. The reason is a change released on 2026-12-22: the field carrying those details can now hold more than one type, and `schema_enforcement_failed` joined the set in that release. The field is `stop_details`, and the release notes described it as a union in the beta types.